DoorDash runs Claude Code across its entire company and, shortly before its episode of Office Hours with Boris Cherny on claude.com, gave every one of its 4,000 employees access to Cowork. Co-founder and CTO Andy Fang talked with Cherny about delivering customer value faster by raising AI fluency across the company. Fang said: “It wasn’t until I was using Claude Code that I was shipping production code again. I had a major comeback.”